Mei has finished the server route that trades a login code for a token. She now needs the exact request that sends the user from the browser back into Zoom.

The partner-built Zoom plugin in Anthropic's knowledge-work-plugins repository includes a deep-linking sample for Zoom Apps, to be run after web-based OAuth. It sends a POST with the access token as a bearer header and an empty `action`:

```javascript
const response = await fetch('https://api.zoom.us/v2/zoomapp/deeplink', {
  method: 'POST',
  headers: {
    'Authorization': `Bearer ${accessToken}`,
    'Content-Type': 'application/json'
  },
  body: JSON.stringify({ action: '' })
});

const { deeplink } = await response.json();
res.redirect(deeplink);
```

The JSON response carries a `deeplink` field, a URL like `zoommtg://zoom.us/...` or similar. Calling `res.redirect(deeplink)` sends the user there so that the app opens in the Zoom client.